**Staged development of complex reports with Claude**

Staged development means building a complex report with Claude in steps, which suits something like a 40-page annual report covering multiple programs. The sequence uses three prompts:

1. "Analyze the data and create an executive summary with key metrics." The user reviews the result.
2. "Now develop the program outcome sections with visualizations."
3. "Add the financial overview and forward-looking goals."

The stages provide checkpoints, letting the user redirect Claude before investing in full execution.